**Honestly, our operators pick "Other" for loads of stoppages. Does that break the bad actor ranking in Claude for Manufacturing?**

It undermines one part of it. The bad actor ranking is the batch mode of the plugin's breakdown-diagnosis skill, and each row includes the asset's most common reason code. Where stoppages are heavily coded "Other," the ranking by reason is not trustworthy, and the mode calls for the report to say so.

The skill treats reason code coverage as a finding of its own. In its view, the gap in coding is itself worth fixing.